**Self-hosted sandboxes in Claude Managed Agents: what moves and what stays**

A self-hosted sandbox, in public beta as of May 19, 2026, is a sandbox that the customer controls and in which Claude Managed Agents runs its tools, instead of running them on Anthropic's infrastructure. Tool execution moves into an environment the customer configures, and so do the files that the tools use. The agent loop does not move: it stays on Anthropic's infrastructure.